Priya has a validated-sounding idea for small farms, but she can't tell whether she is arriving too early or too late.

Anthropic's Founder's Playbook covers this under trend analysis, which means listening for early indicators about timing. It recommends tracking subreddits and LinkedIn groups where the problem is already discussed and noting the exact language users choose. It also suggests asking Claude to identify analogous markets where a similar problem was solved and to extract what worked and what didn't.

The guide's exercise is specific. She asks Claude to identify three external trends, whether regulatory, technological, or demographic, that could significantly affect her market in the next two years. Claude then assesses whether each one is a tailwind or a headwind for her particular hypothesis, that is, whether it could accelerate or threaten the opportunity.